**Reply to an access request: Claude API for the `search` namespace**

Thanks for the ticket. You asked me to loosen our federation rule, the Anthropic resource that maps SPIFFE tokens (JWT-SVIDs) to an Anthropic service account, so that your pods match it too. I will set up something separate, for the reasons below.

Today's rule uses the `subject_prefix` `spiffe://prod.example.com/ns/inference/*`, which covers every workload under the inference namespace. You proposed `spiffe://prod.example.com/*`, and that value matches every workload in the whole trust domain. The recommended pattern is a rule and an Anthropic service account for each namespace, in place of one rule that keeps growing. Federation issuers are registered one per SPIRE trust domain, and you share ours, so no new issuer is needed.

Please send me two answers.

1. **Which SPIFFE IDs do your registration entries use?** Path conventions are up to the operator, and `subject_prefix` should mirror the real ones. If spire-controller-manager's `ClusterSPIFFEID` resource created them with its default, they look like `spiffe://<trust-domain>/ns/<namespace>/sa/<service-account>`. Anything you run on VMs or bare metal may use `spiffe://<trust-domain>/host/<hostname>/<service>`.
2. **Does one workload call Claude, or several?** For a single workload I will enter its full SPIFFE ID with no trailing `*`. We take the narrowest scope that fits.

With one caller, the `match` block would be:

```json
{
  "subject_prefix": "spiffe://prod.example.com/ns/search/sa/worker",
  "audience": "https://api.anthropic.com"
}
```

`audience` stays on the rule in every case, and your spiffe-helper configuration or Workload API call must request the identical value. That lets Anthropic reject SVIDs meant for other relying parties. If the matcher were missing, tokens your pods fetched for unrelated services would be accepted as well.